**A blocked host still shows an API message**

Suppose you blocked Claude Code's web API calls to GitLab, Bitbucket, or Azure DevOps by putting the host's name, with no port, in `sandbox.network.deniedDomains`. You then run `/ship` or `/steward` and see a message that seems to announce an API request. This doesn't mean the block failed, since no call goes out. The message you're seeing is the notice that Claude Code is `about to read` the API, which can be displayed even for a denied host.